**Q: New to this. How do I tell Claude that my app has a tool it can call, and do I register it somewhere once?**

With the Claude Messages API, you tell Claude about a tool by sending a tool definition, a block of JSON that says the tool exists. It goes in the `tools` list of each request, so include it every time you want the tool available.

A tool definition has four parts:

- `name`: what Claude calls the tool by.
- `description`: plain text explaining the tool.
- `input_schema`: the tool's parameters, written in JSON Schema.
- `input_examples`: sample inputs. This part is optional.

Claude doesn't receive the function that runs the tool, so the definition and the results you return are all it knows about that tool.